# Troubleshooting: Common Sticking Points with Claude Code and Agents

Each entry below describes a situation and points to the technique or topic in Claude Academy's "Build with Claude" collection (academy.claude.com) that addresses it.

### "I don't understand what Claude Code does or how to use it for my job."

Go to the collection's introductory Claude Code material. It covers what the product is and how it works, along with the core workflows used for real work.

### "I want Claude Code to handle one kind of task my way."

Write a skill. Skills are something a user can author, and Claude Code follows a skill when the task at hand calls for it. The collection includes a topic on writing them.

### "The task is very large."

Consider dividing it among subagents, which are agents that each take a portion of a bigger job. The subagents work in parallel. Splitting a big task in this way is one of the techniques that the collection teaches.

### "I want to step away from a long session, but I'm not sure I can rely on it."

Running long, hands-off sessions is its own topic in "Build with Claude". A hands-off session is one that continues without a person directing every step, and the material is about running such sessions so that they can be trusted.

### Telling the last two apart

The subagent topic concerns how a big task is divided into parallel work. The hands-off topic concerns sessions that are long and trustworthy without supervision. A person whose problem is a task's size looks at subagents, and a person whose problem is leaving a session alone looks at hands-off sessions.